An administrator at a university research lab is writing a script to edit every trusted identity provider in the lab's Anthropic organization. She holds a valid admin token and wants to know whether the script can run unattended for all of them.

It may not cover every one. Her script calls the Claude API's Update Federation Issuer endpoint, `POST /v1/organizations/federation_issuers/{federation_issuer_id}`, with an OAuth access token that has the `org:admin` scope. A federation issuer, the record of a trusted external OIDC provider, can back workload identity federation rules, and those rules have scopes. When an issuer backs a rule whose scope is anything other than `workspace:developer` or `workspace:inference`, updating that issuer may require a Console session. She should check which scopes each issuer's rules use and be ready to make those updates with a Console session.